The tax-season-organizer skill in Anthropic's Small Business plugin ends its quarterly estimated tax summary with an Assumptions section that bullets every assumption made:

- The bracket rate
- The business structure
- State taxes excluded
- The deductible half of self-employment tax included
- Deductions not applied: home office, QBI (qualified business income), and depreciation